A release engineer at a device maker has checked the licenses of the dozen libraries his team imports directly. He worries about the libraries those libraries pull in, and about two packages whose license he simply could not find.

The quality checklist in the oss-review skill, part of the ip-legal plugin in Anthropic's claude-for-legal repository, covers both concerns before a memo is delivered. Every dependency must have a classification, including transitive dependencies (the ones brought in indirectly) where available. License-unknown packages must be flagged, not defaulted to permissive.

The classifications Claude assigns are permissive, weak copyleft, strong copyleft, public domain, non-OSI, and unknown. His two mystery packages get the "unknown" label and a "needs review" flag. The skill's reasoning is that an unclassified dependency should stop a ship decision rather than slip through.